**What to do when an organization's block stops you from allowing a host**

Your request to allow a host in a Bundle's domain entry has hit a block entry that the Claude Tag API (beta, only for Claude Enterprise organizations) cannot modify. Removing the host from the request is one way forward. To keep the host, open claude.ai and change the blocking entry there; when it's missing from claude.ai, turn to your Anthropic account team. These steps apply to a `400` response whose message starts with `match.hosts:` and whose code is `credential_host_restricted`.